**SDK type of a `configs` entry (Claude Managed Agents)**

`configs`, spelled `Configs` in C# and Go, is the array of per-tool settings on the `agent_toolset_20260401` toolset in Claude Managed Agents (beta). The Claude SDKs type each of its entries as a union that has one member for each built-in tool, with `type` as the discriminator. When an SDK takes typed values instead of plain dictionaries or hashes, the array's element type is the union itself, and you construct every entry from the member type for the tool being configured.